An operations manager at a furniture maker notices that he spends most of his time with AI tools reviewing one small output after another. Little time remains for asking whether the project is the right one to pursue.

Anthropic's July 16, 2026 article on Claude Fable 5 in Claude Cowork describes a different working pattern, comparing it to working with a highly capable colleague. The pattern has three moves. The user explains the situation, agrees on what a strong final result looks like, and then lets the colleague work. Anthropic's reasoning is that Claude Fable 5 applies context, preferences and skills across entire tasks, where previous models may have lost track over long stretches. Less of the manager's time then goes to checking each step, so more of it can go to deciding what the work should be.